A manufacturer's head of litigation now only defends cases, wants a more cautious line on incoming demands, and has retained a firm for patent disputes. What will each update do to the commands in Anthropic's litigation-legal plugin (claude-for-legal repository)?

The `/litigation-legal:customize` skill has Claude explain downstream effects before confirming a change, and its examples match all three:

- Switching side from mixed to defense-only makes `/matter-intake` stop asking the plaintiff-side questions. `/demand-draft` still works for defense-side pre-suit demands, but the starting frame is different.
- Tightening the high-risk threshold in risk calibration routes more inbound demands and subpoenas through `/matter-briefing` and `/oc-status`.
- Adding a standing outside counsel (OC) for IP matters makes `/oc-status` include that firm in weekly sweeps for IP-tagged matters.

He would make these as three separate changes.